Thumbnails need only 160x90 pixels in the resolution list of the partner-built Zoom plugin's Windows rendering example, and that size is `ZoomVideoSDKResolution_90P`. Small previews use 320x180, selected with `ZoomVideoSDKResolution_180P`. Standard video at 640x360 is `ZoomVideoSDKResolution_360P`. For HD, 1280x720 corresponds to `ZoomVideoSDKResolution_720P`, and Full HD at 1920x1080 corresponds to `ZoomVideoSDKResolution_1080P`. These five are the fixed resolutions the example gives for the Zoom Video SDK Canvas API.